**`budget` in Amazon Bedrock create-session requests**

`budget` is an optional field of `POST /anthropic/v1/sessions`, the beta endpoint for creating Claude Managed Agents sessions on Amazon Bedrock. It sets an enforced spend ceiling for the session, and a request without it creates an uncapped session. One condition applies: every model the session can run must have a list price. That covers the agent's own model and the model of each agent in its `multiagent` roster. Otherwise the request fails with a 400 error.